A JSON body with `"type": "rbac_group"` and `"source_type": "direct"`, an `id` such as `rbac_group_012rppKaSVsmTo6NqRDXQXNF`, and a `role_ids` array holding IDs like `rbac_role_016J8xVtKpDq3Wy9ZmN2hR4s` describes an RBAC Group in the Claude API. Alongside those four fields come the group's `name` and two timestamps, `created_at` and `updated_at`. This is the shape of the HTTP 200 example response from the beta Update RBAC Group endpoint, which is open only to Claude Enterprise organizations.